**The machine decision on the short Operations page**

The machine decision is an entry under Today's decisions on the short Operations page, which the morning-plant-pulse skill in the Claude for Manufacturing plugin produces. It concerns the worst asset by downtime month to date and runs to four sentences at most. They are: "Safety status: not assessed", whenever there is no diagnosis since the last failure; the actions; one evidence line; and "Precaution, not a finding: …", which appears only when there is lockout advice.